**Capping how long a test may work**

Lars looks after automated checks for a company's Claude Code plugin. He wants one test to stop after ten turns and to use only a short list of tools, and he has tried writing "stop after ten steps" into the request itself.

Those limits belong in the case's settings. For `claude plugin eval` (Claude Code v2.1.269 or later), each case sets them in the frontmatter of its `prompt.md`, the block between `---` lines above the prompt:

```markdown
---
max_turns: 10
allowed_tools: [Read, Glob, Grep, Skill]
---
```

The same frontmatter also takes `timeout_seconds`, `model`, and `tags`. During a run, Claude works until it finishes or reaches the case's turn or time limit, and `allowed_tools` names the tools the case may use. Lars can remove his instruction from the body, which is the message Claude receives exactly as written.